Speeding up a Claude-powered app through repeated eval runs calls for a latency column, and reducing its spend calls for a cost column. The goal forces the column, regardless of what was chosen for display when the eval was set up in build-eval. Before such a hill-climb starts, open the loop's state file, `_state.json`, and check its `perf_fields` for the matching name: `latency_s` when the goal is latency, `cost_usd` when the goal is cost.